An intern's C++ meeting bot on Windows keeps stopping at sign-in, and all she knows is that it did not work. She needs to tell missing credentials apart from a bad token or a slow response.

The partner-built Zoom plugin, in Anthropic's knowledge-work-plugins repository, includes an `AuthServiceEventListener` template in its Windows Meeting SDK reference. Its `onAuthenticationReturn` method switches on the Zoom Meeting SDK's `AuthResult` value and gives three failure codes their own messages:

```cpp
case AUTHRET_KEYORSECRETEMPTY:
    std::cerr << "SDK Key or Secret is empty" << std::endl;
    break;
case AUTHRET_JWTTOKENWRONG:
    std::cerr << "JWT token is invalid" << std::endl;
    break;
case AUTHRET_OVERTIME:
    std::cerr << "Authentication timeout" << std::endl;
    break;
default:
    std::cerr << "Authentication failed: " << ret << std::endl;
```

So an empty key or secret, an invalid JWT token and a timeout each show up by name. Any other non-success code falls to `default`, which prints a generic failure along with the value of `ret` for her to look into.